A farm-management assistant holds season-long conversations. Whenever the team adds a field to its irrigation tool, they rewrite the request's tool list and lose the prompt cache on those long threads.

Since September 22, 2026, tools can be defined inside a mid-conversation system message instead. The feature was released in beta on the Claude API with the `inline-tools-2026-09-15` beta header. A `tool_addition` block in that system message can carry the tool's full definition:

```
tool: {"type": "tool_definition", "definition": {...}}
```

The team puts the revised irrigation schema in `definition` and leaves the `tools` parameter as it is, so the prompt cache isn't invalidated. The same mechanism adds a brand-new tool or moves a server tool to a newer version. Adding and removing tools by reference is covered by the same header.